**Q: I assumed that for text to SQL you have to tell Claude "SQL only," or the explanation gets mixed into the query. Can I get both?**

Yes. The chain-of-thought prompt in the Claude Cookbook guide "Text to SQL with Claude" (September 23, 2024) asks for step-by-step reasoning and the query together, and keeps them apart with XML tags. Its closing instruction reads:

```
Within <thought_process> tags, explain your thought process for creating the SQL query.
Then, within <sql> tags, provide your output SQL query.
```

The order places the reasoning first and the SQL second. Because the query has its own `<sql>` block, your code can parse it out separately from the explanation. The guide's Python code sets the model to `claude-sonnet-5-5`, and its sample response follows this layout: numbered steps, then the query.